**We set isLocalDevMcpEnabled to false, yet a local server from one of our org plugins is running. Bug?**

That's expected behavior. Claude Desktop on 3P starts the local MCP servers of a plugin in the system-wide `org-plugins/` directory even when `isLocalDevMcpEnabled` is `false`. A server defined with a `command` entry in the plugin's `.mcp.json` file therefore still runs with that setting turned off.

The exception is servers packaged as desktop extensions in `.mcpb` and `.dxt` files, which plugins can bundle in Claude Desktop 20.10192.0 or later. Those servers don't start when the setting is `false`.